Approving a whole group chat in a Claude Code channel approves every member of it: anybody in that group could then push text into the session. This happens when the channel server compares the room identity, such as `message.chat.id`, with its allowlist, because in a group the room and the author are different identities. The check should identify the person who wrote the message, which makes the sender identity, such as `message.from.id`, the field to gate on. Channels remain a research preview that Team and Enterprise organizations need to turn on explicitly.